**Q: Our security team and our platform team both keep editing the same Claude Code `managed-settings.json`, and we step on each other. Is there a cleaner way?**

Yes. Managed settings are the policy an organization deploys to developer machines, and a file-based policy can be split into pieces. Create a `managed-settings.d/` directory beside `managed-settings.json`, in the same system directory, and give each team its own JSON file there. Nobody has to edit the shared file.

The system directory depends on the operating system:

- macOS: `/Library/Application Support/ClaudeCode/`
- Linux and WSL: `/etc/claude-code/`
- Windows: `C:\Program Files\ClaudeCode\`

On Linux, for example, the security team could own `/etc/claude-code/managed-settings.d/20-security.json`. Claude Code merges `managed-settings.json` and the directory's files into one file-based policy.